Whether a gap in how agent-backed systems work over the Model Context Protocol (MCP) needs protocol support is a question to be evaluated. Three responses are possible: a recommendation for evolving the protocol, additional extensions, or documentation of a consistent way to use the primitives MCP already has. The group that will choose among them, drawing on prototypes and production use cases, is the MCP Agents Interest Group.